**Get Messages Usage Report (Claude API, beta organization Usage Report)**

Get Messages Usage Report is an endpoint in the Usage Report group of the Claude API's beta organization reference. It is called with an HTTP GET request:

```
GET /v1/organizations/usage_report/messages
```

The response is a report of how much your organization has used the Messages API, with the usage aggregated into time buckets. Anthropic's API reference labels this endpoint [Legacy].